Last Monday's export was overwritten by accident, and a developer at a regional library consortium hopes to fetch it again. The export listed which Claude Enterprise security controls passed that morning, and a colleague wants to compare it with today's.

It cannot be recovered from the Compliance API's Security posture endpoint. A call to `GET /v1/compliance/organizations/{organization_id}/security_posture` stores no result, and the next call evaluates every control again at its own time. There is no way to ask for an earlier date either: the endpoint has no subresources, and any query parameter returns 400.

The export job has to keep its own history. Saving each JSON response under a name built from `organization_id` and `evaluated_at`, the time of evaluation, gives every run a separate file. A qualifying request does record a `compliance_api_accessed` activity whose `url` names the organization read, but the endpoint keeps no copy of what it returned.